A report designer is laying out pages for a trial forecast and needs to know how many charts to expect, in what format, and where the captions live.

The sim_finalize prompt of the Clinical Trial Forecast skill (anthropics/life-sciences) specifies eight matplotlib figures, saved as PNG at 150 dpi in `figures/`:

```
effect_waterfall.png
anchor_convergence.png
pos_sensitivity_curve.png
winners_curse.png
tornado.png
pts_vs_n.png
endpoint_binding.png
epistemic_decomposition.png
```

Claude is told to give each one a title that states the takeaway and axes with units. Each also gets a one-sentence caption, stored in `figures/captions.json` as a mapping from filename to caption. The folder may end up holding more than eight images, because the prompt says to keep any earlier figures that are still correct.